A statistician at an agricultural company tries to bring two years of crop-trial projects from the standalone Claude Science app into Claude and learns that his organization doesn't permit it. He fears the projects are gone.

They aren't. App work isn't deleted when an organization disallows adding it to Claude. It stays on the computer or server where he used the app. What he loses is the ability to open it in the app after December 16, 2026, or January 8, 2027 for Enterprise.

His first step is to ask his admin whether they can allow it. The admin may be unable to: a small number of organizations don't have this option yet because of their data and compliance configuration. He can download what he needs while app access lasts, or copy his files without the app afterward.